**Q: Our audit feed has a new entry typed `ccr_agent_proxy_destination_created`. What is a "destination" here, and how do I tell which profile it belongs to?**

In the Compliance API activity feed (GET `/v1/compliance/activities`), that activity records that someone created an agent proxy destination. A destination is a server to which a rule can send a session's allowed outbound requests, in place of the host that each request names.

Two identifiers locate it. `destination_id` names the new destination and looks like "apd_01HX...". `profile_id` names the agent proxy profile that owns it and looks like "capp_01HX...". A profile is a named, reusable bundle of access policy for Claude Code sessions, so `profile_id` is the value to match against that profile's other activities.